At a faculty meeting, a professional responsibility professor asks what ethical guidance the clinic's AI drafting tool points students to. The output of the `/legal-clinic:draft` skill, from the legal-clinic plugin in Anthropic's claude-for-legal repository, closes by citing ABA Formal Opinion 512 (2024). As the skill describes that opinion, generative AI use requires competence, supervision and verification. The closing note reads:

> "ABA Formal Opinion 512 (2024): generative AI use requires competence, supervision, and verification. This draft is designed to be supervised and verified — it is not designed to be trusted without that."

The note is part of the skill's output template, so a student meets it at the end of the draft. The same output carries inline flags for checking, a student review checklist, and a requirement that a licensed supervising attorney sign off.